An MCP (Model Context Protocol) server may ask a Claude Code user to complete a form or to visit a link, and in cloud sessions those requests once went unseen. Form requests were canceled without the user noticing until Claude Code 2.1.316 brought a form card on October 31, 2026, with the choice to fill in or decline. Link requests became visible on November 3, 2026, when Claude Code 2.1.317 introduced a link card offering to open or decline.